**Q: I'm new to this. What should my CLAUDE.md say about how the project is laid out if I want the claude-md-improver skill to rate that part well?**

Give it a clear map of the codebase. The claude-md-improver skill, from the CLAUDE.md Management plugin in anthropics/claude-plugins-official, judges this under a criterion called Architecture Clarity, worth 20 points. Full marks require four things: key directories explained, relationships between modules documented, entry points identified and data flow described where it is relevant.

A good overview of the structure with minor gaps scores 15. A basic directory listing on its own scores only 10, so naming the folders gets half the points. Vague or incomplete information scores 5, and a file with no architecture information scores 0.